Nobody in Yuki's Model Context Protocol (MCP) Working Group can say which proposals are in progress, who drives each, or when they are due. She has been keeping a private spreadsheet.

SEP-2149, the Final process proposal created 2025-01-15, gives that information a public home: the charter's "Deliverables & Success Metrics" section, required for Working Groups. It contains an Active Work Items table:

| Item | Status | Target Date | Champion |
| - | - | - | - |
| SEP-XXX: Name | Draft/Review/Approved | Date | Name |

It also contains Success Criteria, which are measurable outcomes for the group's success. Yuki moves her rows there and writes criteria that can be measured.

Interest Groups work differently. They do not track formal deliverables, though they may list current discussion topics or planned outputs, such as problem statements and recommendations, in their charter.